For `rate_limit_id`, the last segment of `POST /v1/organizations/workspaces/{workspace_id}/rate_limits/{rate_limit_id}` in Claude's Rate Limits API (Admin API), two lookups supply a valid value. The organization rate limits endpoint exposes it as the `id` of the group's entry. The workspace list endpoint exposes it as the `rate_limit_id` field of the group's entry. Either one, such as `rlt_01NwFawrTvAijwqn8AjKVBPS`, selects the rate limit group whose workspace limits are being set or cleared. The IDs vary from one organization to another, so each organization you manage needs its own lookup.